**Step by step: a background future is done, then what?**

*New to futures. Once a slow tool's thread ends in Anthropic's Python async tool loop example for Claude, how does the code clean up and tell success from failure?*

The `take_finished` helper first removes the call from its two tracking dicts, `running` (futures) and `packages` (package names), and then asks the future for an exception:

```python
del running[tool_use_id]
package = packages.pop(tool_use_id)
error = future.exception()
```

If `error` is `None`, the call gets a normal final `tool_result` holding `future.result()`. Otherwise the helper reports a failure:

```python
{
    "type": "tool_result",
    "tool_use_id": tool_use_id,
    "content": f"{package}: {type(error).__name__}: {error}",
    "status": "failed",
}
```

That content string lists the package, the exception's class name and its message, separated by colons.